**Script-written prompts and the safety classifier**

So that the safety classifier would not take script-generated text for the user's words, Claude Code started framing that text as authored by the script when it was delivered to a subagent. The change shipped on September 18, 2026 in version 2.1.277 and covered Bedrock, Vertex and Foundry. The text in question was the computed prompt that a workflow script passes through `agent()`.